**`managedMcpServers` in Claude Code**

`managedMcpServers` is a managed setting through which an administrator gives every Claude Code user a set of remote MCP servers. It does not take exclusive control of MCP: the servers that users add themselves stay in place, and the organization's servers arrive in addition to them. The setting requires Claude Code v2.1.259 or later. Clients on earlier versions ignore the key, so their users do not receive the listed servers.